**Java SDK: where does `"rate_limit_error"` live on the exception?**

*I catch `AnthropicServiceException` around my Claude API calls in a Java backend. A teammate on the Python side logs names like `rate_limit_error`. How do I get the same name into my logs?*

Call `.errorType()` on the exception. In the Claude API Java SDK, the API error type string comes from that method, and not from the `.type` property your teammate reads in Python.

```java
catch (AnthropicServiceException e) {
    System.out.println(e.errorType());
}
```

`AnthropicServiceException` is the base class in `com.anthropic.errors.*`, so place narrower clauses such as `NotFoundException` and `RateLimitException` above it if you handle those cases separately. The value is the API's name for the error, for example `"rate_limit_error"` for a 429 or `"overloaded_error"` for a 529.